**Telling older Claude Code builds apart by their disabled-feedback message**

If Claude Code tells you `/feedback is disabled by your organization's policy. Contact your organization admin to enable it.`, you are reading the wording that builds before v2.1.302 used. A second difference concerns the trigger. When the feedback service refused a report, older builds didn't go on to answer later feedback commands with the disabled-by-policy message. That reaction to an earlier refusal was absent in every version before v2.1.319.